**How a Claude Code cloud-provider workflow gets its OIDC token**

When the Claude Code GitHub Action runs through your own cloud account on Amazon Bedrock, Google Cloud's Agent Platform or Microsoft Foundry, the cloud hands out credentials in exchange for an OIDC (OpenID Connect) token from GitHub. GitHub issues that token only if the workflow file, for example `.github/workflows/claude.yml`, grants a specific permission. Next to `contents: write`, `pull-requests: write` and `issues: write`, which Anthropic's example workflows also set, the `permissions` block needs this line:

```yaml
id-token: write
```